**Appending long instructions to Claude Code subagent prompts**

Some instructions meant for the end of every subagent's system prompt (forked subagents excepted) won't fit comfortably as a command-line argument to `--append-subagent-system-prompt` in non-interactive Claude Code. Save the text in a file and hand over its path. With Claude Code v2.1.261 or newer, the flag that accepts the path is `--append-subagent-system-prompt-file`:

```bash
claude -p --append-subagent-system-prompt-file ./review-rules.txt "Review my changes"
```